# Code review: a `statusLine` setting for Claude Code

The author's status line (the custom bar at the bottom of Claude Code) prints a clock and the `vim.mode` field of the session data. The submitted block for `~/.claude/settings.json`:

```json
{
  "statusLine": {
    "type": "command",
    "command": "~/.claude/statusline.sh",
    "padding": 2,
    "refreshInterval": 0
  }
}
```

**`type` and `command`: approved.** A manual configuration sets `type` to `"command"` and gives `command` either a script path or an inline shell command. The `statusLine` field can live in user settings, as here, or in project settings.

**`padding`: keep it, but fix the description.** The change description says that the text will start two characters from the terminal edge. It won't. The value counts extra characters of horizontal spacing added to the spacing that the interface already applies, so it is a relative indent. When omitted, it is `0`.

**`refreshInterval`: change needed.** This field is a number of seconds, and the smallest allowed value is `1`. Setting it is right for this script, since a clock is time-based data and without the field the command runs only on events. The timer adds runs alongside the event-driven ones. It also helps when background subagents change git state while the main session is idle.

**Missing `hideVimModeIndicator`.** Since the script already renders the vim mode, the built-in `-- INSERT --` text below the prompt repeats it. Setting this field to `true` suppresses the built-in text.

Suggested revision:

```json
{
  "statusLine": {
    "type": "command",
    "command": "~/.claude/statusline.sh",
    "padding": 2,
    "refreshInterval": 1,
    "hideVimModeIndicator": true
  }
}
```